**Q: I'm new to support tooling. What is co-browsing supposed to fix, according to the Zoom plugin in anthropics/knowledge-work-plugins, and what does it suggest building with?**

The customer support co-browsing guide in that Zoom plugin starts from a familiar support problem: customers have trouble describing what is going wrong or completing complex forms, and the result is long support calls and high frustration. The guide's proposed solution is the Zoom Cobrowse SDK. With it, a support agent can view a customer's browser and assist in real time. The solution also includes privacy controls for sensitive data, and the guide's example uses them to hide certain form fields from the agent.